**Hi! I'm pretty new to all this and run a small shop's social media by myself. A friend told me the Hermoso plugin can line up my posts ahead of time from inside Claude, and even do campaigns with creators. Did she get that right?**

She did, going by Hermoso's listing in the Claude plugin marketplace. It says you can "publish and schedule your own posts" and "run creator campaigns," both from Claude. Note the wording on posts: the publishing and scheduling are for your own posts. Hermoso bundles seven connections in one plugin, and the listing names Social Scheduler and Creator Campaigns among them.